When a person leaves and an admin deprovisions them in the organization's identity provider, their access to Claude connectors is removed in that same step. Any session the person already has with a connector lasts until that connector's access token is revoked or expires. This revocation behavior applies to connectors set to IdP-managed auth, one of the two identity sources in Enterprise-managed auth for Claude Team and Enterprise plans.